**Question:** Anthropic just emailed our organization that a bucket failed its daily check. The bucket belongs to a customer we serve with Enterprise Frontier Safeguards. What's our job here?

**Answer:** Tell that customer. For a failed daily bucket check, and likewise for a revoked or disabled key, Anthropic usually emails your organization rather than your customer, so they may not know yet. The customer who holds the key or bucket is the one who can fix the failure, in their own cloud account.

Don't make this email your only signal for future failures. Ask customers who hold their own Enterprise Frontier Safeguards bucket to check that new objects keep arriving in it.